Priya manages a backend team and is preparing a quarterly review. Her director has asked how much code the engineers wrote and deleted with the help of Claude's coding tool, and she wants real numbers to show.

The Claude platform's organization Analytics API has an object for this, `AnalyticsLinesOfCode`, which reports lines of code added and removed via Claude Code. It has two fields, and both are numbers. `added_count` is the lines of code added, and `removed_count` is the lines of code removed. With made-up values, the object looks like this:

```json
{
  "added_count": 420,
  "removed_count": 135
}
```

Because additions and removals arrive as separate counts, Priya can give each its own column in her review and show cleanup work alongside newly written code.